A row 10 placeholder gets its content from the response entry of the Compliance API's Security posture endpoint. In the daily Security posture check it stands in for an activity missing behind a visible attestation, so mark it as having no activity. Each run that shows the attestation refreshes its `status` and `state`. During decision-table lookups, treat it as an `attested` activity at that `attested_at`, with the value that pairs with its `status`, if any value does.